Users of Noor's recipe-planning app retitle their chats constantly and flip labels back and forth. She considered limiting edits, assuming that each change would rewrite a large conversation file and that repeated edits might conflict.

With the Claude Agent SDK for Python (`claude-agent-sdk` v0.1.51 or later), neither worry applies. `rename_session()` sets a session's title and `tag_session()` sets its tag, a single string. Both work by appending a metadata entry to the transcript, which makes them cheap, and the most recent call wins.

```python
from claude_agent_sdk import rename_session, tag_session

rename_session(session_id, "Dinner ideas", directory=PROJECT_DIR)
rename_session(session_id, "Weeknight dinners", directory=PROJECT_DIR)
tag_session(session_id, "needs-review", directory=PROJECT_DIR)
tag_session(session_id, "favorite", directory=PROJECT_DIR)
```

On the next `list_sessions()` call, this session has `custom_title` set to `"Weeknight dinners"` and `tag` set to `"favorite"`. Because a tag is one value and not a list, the second tag replaces the first.